# A Conversation About a Slow Operations Agent

*Two engineers discuss an agent built on the Claude API with two hundred internal tools.*

**Junior:** Every request loads all two hundred tool definitions, yet a typical question touches three.

**Senior:** That is the case for tool search, a server-side tool. Claude discovers the relevant tools from the library dynamically, so you don't have to put every definition in the context window. It is meant for a large library where any given request needs only a few tools.

**Junior:** If the visible tools differ as the conversation goes on, don't we lose the prompt cache?

**Senior:** No. When Claude discovers a tool, its schema is appended to the request. It isn't swapped in for something already there, so the cache is preserved.

**Junior:** Will that also fix the weekly report? It checks forty services one after another and is slow.

**Senior:** That is a separate cost. Tool search deals with definitions, and your report suffers from results. With standard tool use, each of those forty calls is a round trip: the result lands in Claude's context, Claude reasons, then it makes the next call. Latency and tokens add up, mostly for data nobody needs again.

**Junior:** What replaces that?

**Senior:** Programmatic tool calling. Claude composes the calls into a single script, and only the script's final output comes back to it.

**Junior:** How do I recognize the next task that needs it?

**Senior:** Look for either of two signs. The task chains many tool calls, like your report, or its intermediate results are large and ought to be filtered before they reach the context window.